Moving a Claude workload to another platform doesn't change how long a prefix must be for prompt caching: the minimum cacheable prefix of a model applies wherever that model is available. Amazon Bedrock comes with one more step. For per-model minimums, for what happens when caching fails, and for the names of the usage fields, Anthropic's docs also direct Bedrock users to AWS's prompt caching documentation.